Two co-founders of a construction-estimating startup disagree about where the company is heading. One wants to stop raising money, and the other expects to sell. They worry that they must choose before they can prepare. Anthropic's Founder's Playbook, a guide to building an AI-native startup, says the threshold for exiting the Scale stage typically takes one of three forms: sustainable profitability at a scale that no longer requires external capital, IPO-readiness, or acquisition. The requirements are shared. According to the guide, all three need growth that is systematic and auditable, a product moat (an advantage that is hard to replicate) that stands up under scrutiny, and an organization that is operationally mature and sustainable. Work on those three requirements serves either co-founder's preferred outcome.